**`"omitted"`, the default for `thinking.display`**

`"omitted"` is what `thinking.display` equals when a Claude API request doesn't set it. Under this value, the progress-update `thinking` blocks from Claude Fable 5.1, which would hold its short notes between tool calls, come back empty. An agent can therefore look silent while its updates simply fail to reach the user. Check this setting first when diagnosing missing narration. The values `"updates"` (beta, header `thinking-display-updates-2026-08-18`) and `"summarized"` both deliver the notes.